Imagine a weather tool whose call to an outside service throws partway through an agentic loop. Under the beta tool runner in the Claude SDKs, the exception is caught and, by default, turned into a result that goes back to Claude so it can react to the failure. Claude receives only the exception's message, plus its type in Python, and never the complete stack trace. The tool result is marked with `is_error: true`.